**"Best practices for computer and browser use with Claude" on the limits of thinking**

Anthropic's May 2026 article "Best practices for computer and browser use with Claude" explains why additional thinking doesn't always improve UI automation. It describes these tasks as fundamentally different from coding or math problems. Most computer use actions, such as identifying the right element and clicking in the right place, are perceptual and mechanical rather than deeply logical. The article's guidance covers the Claude 4.6 family (Opus 4.6, Sonnet 4.6, Haiku 4.5) and Claude Opus 4.7, and it rests on internal experimentation that Anthropic may update.